Step 0 of the competitive-analysis skill in Anthropic's anthropics/financial-services repository is titled "Industry-defining metrics." Before any other analysis, it has Claude ask which 3-5 metrics the industry actually runs on and then apply those same metrics consistently to every competitor in the deck. The step includes a table covering SaaS, payments, marketplaces, retail and logistics. When the industry isn't in that table, Claude is told to pick the metrics that investors and operators benchmark on.